**Q: Our host answers some permission requests on its own, without prompting a person. Is there a way to label those answers in the Claude Agent SDK for TypeScript?**

Use `config`. Version 0.3.336 of the SDK added `config` to `PermissionDecisionClassification`, the type that classifies a permission decision. It was added so that a host can report a permission answer that it made without asking anyone.

When your host code settles a permission request by itself, with no person consulted, `config` is the classification to report for that answer. You need SDK 0.3.336 or newer, since that is the version in which `config` joined `PermissionDecisionClassification`.